**Q: We call Claude through the Messages API today. I believe MCP tunnels work there too, and not just in Managed Agents. Do I have that right, and who sets them up?**

You have it right. MCP tunnels, which reach Model Context Protocol (MCP) servers inside a private network without exposing them to the public internet, are supported in both Claude Managed Agents and the Messages API. Organization admins manage them, and they do so from workspace settings within the Claude Console. Your side also deploys the lightweight gateway that makes the tunnel's single outbound connection. Anthropic announced MCP tunnels on May 19, 2026 as a research preview, with access granted by request.